Gwen, an office manager, was showing Cowork how she files supplier invoices by letting it capture her steps. A delivery arrived, her screen locked, and she spent the afternoon away from her desk. When she returned, the capture was gone.

She was using Record a skill in Cowork. Claude Desktop v6.28899.2 (2026-11-19) changed it to stop recording when the screen locks, the computer sleeps or, on Mac, the person switches users. The stopped recording waits for a choice between Done and Discard, and it is discarded after an hour. Gwen's had waited longer than that. If she is interrupted again, she has an hour to come back and choose Done, or she can choose Discard and record the process from the start.